**Claude Code transcript files and their limit for hook debugging**

Claude Code transcript files are JSONL logs of a session's full history, and they give visibility into tool calls and responses without any setup. They show what Claude did, but they do not show why a hook approved or blocked an action. A hook is a custom shell command that runs automatically when a targeted session event occurs. Because of this gap, Anthropic's December 11, 2025 article on configuring hooks recommends adding logging to the hook scripts themselves for hook-specific debugging.